**Source-attribution tags in the ip-legal cease-desist skill**

The cease-desist skill in the ip-legal plugin (Anthropic's claude-for-legal repository) tells Claude to preserve source-attribution tags on the citations in a cease-and-desist draft. Each tag records where a citation came from. There are six:

```
[Westlaw]
[CourtListener]
[Descrybe]
[user provided]
[model knowledge — verify]
[web search — verify]
```

Citations carrying a tag flagged `verify` are the first to be checked.